At `low` effort, Claude Fable 5 lost 1 to 3 points of accuracy and cost a third to a half less per task in Anthropic's runs. Effort is a level chosen for each request on Claude Platform, and it is one of the levers that exchange cost for intelligence. The result came from four benchmarks: WideSearch, DeepWideSearch, BrowseComp and GDPval. It describes Claude Fable 5 on those benchmarks only, and Anthropic recommends confirming such comparisons on a developer's own tasks.